**I figured nf-core/sarek falls back to GRCh38 when I leave out the genome option. True?**

Not according to the sarek 3.7.1 reference in Anthropic's Bio-Research plugin. Its parameter table shows no default for `--genome`, which takes values such as `GRCh38` or `GRCh37`. The `--tools` parameter has no default there either; it takes a comma-separated list of the tools to run.

The reference's full germline, somatic and exome commands state both options explicitly. The single-sample germline example, for instance, reads:

```bash
nextflow run nf-core/sarek -r 3.7.1 -profile docker \
    --input samplesheet.csv --outdir results --genome GRCh38 \
    --tools haplotypecaller,snpeff
```